The maximum resolution for computer use with Claude Opus 4.8 is 2576px / 3.75MP, and the capability works across resolutions up to that ceiling. Computer use, in which the model operates a computer based on images sent to it, does not have to run at the maximum. Internal computer use testing shows that images sent at 1080p give a good balance between performance and cost.